`cache_control` is the field that enables prompt caching in the Claude API, and the TypeScript SDK accepts it in two places. Set once at the top level of a `client.messages.create` request, it gives automatic caching, which is the recommended approach. Attached to individual content blocks, it gives manual caching, meant for fine-grained control over what is cached.

```typescript
// Automatic: a top-level field of the request
cache_control: { type: "ephemeral" },

// Manual: a property of one content block
system: [
  {
    type: "text",
    text: "You are an expert on this large document...",
    cache_control: { type: "ephemeral" },
  },
],
```